**Server-fetched web content in the Model Context Protocol**

Suppose an MCP server pulls data over the internet and offers it as a resource, which is URI-identified context for a language model, and the client can only get that data by reading it via the server. The network origin of the data might suggest a web address as the identifier. MCP version 2026-07-28 advises otherwise: for such cases the server SHOULD choose some other URI scheme, or create a custom scheme that conforms to RFC 3986, in place of `https://`. That scheme is meant for resources that clients load directly by themselves.